**The model picker**

The model picker in the Claude desktop app's Code tab chooses which model a Claude Code session uses. It sits toward the right end of the row under the prompt box, the same row that begins with the environment selector. Your first selection isn't permanent, since you can return to the picker later and change the model.